An `mcp_toolset` entry with only `type` and `mcp_server_name` enables every tool of a Model Context Protocol server with default configuration. This Python SDK request uses the beta MCP connector that way with `claude-opus-5-6`:

```python
client = anthropic.Anthropic()

response = client.beta.messages.create(
    model="claude-opus-5-6",
    max_tokens=1000,
    messages=[{"role": "user", "content": "What tools do you have available?"}],
    mcp_servers=[
        {
            "type": "url",
            "url": "https://example-server.modelcontextprotocol.io/sse",
            "name": "example-mcp",
            "authorization_token": "YOUR_TOKEN",
        }
    ],
    tools=[{"type": "mcp_toolset", "mcp_server_name": "example-mcp"}],
    betas=["mcp-client-2025-11-20"],
)
```

The toolset refers to the server by the `name` given in `mcp_servers`.